Testing a microphone setup for a voice assistant built on ElevenLabs and Claude takes one line in the terminal, with no script file needed:

```bash
python -c "import sounddevice as sd; print(sd.query_devices())"
```

The line calls `query_devices()` from the sounddevice package and prints what it returns. It follows the macOS, Windows and Linux permission fixes in the troubleshooting guide of the ElevenLabs <> Claude cookbook, which Anthropic keeps in its claude-cookbooks repository on GitHub.